**Q: Which Kubernetes Secrets hold credentials in a Helm install of the Claude Enterprise MCP tunnel stack? I inherited this cluster and have to clean up after a compromise.**

Look for `mcp-tunnel` plus each Secret created for a token, a certificate authority (CA), or a certificate:

| Secret | Contents |
| --- | --- |
| `mcp-tunnel` | CA and server certificate, stored by setup |
| `tunnel-connect` | Connect token |
| `tunnel-setup` | Setup token |
| `tunnel-ca` | Your own CA |
| `tunnel-tls` | Your own server certificate |

The names in your cluster may differ, because a name changes when you replace a connect token or your own CA. List what is really there:

```bash
kubectl -n mcp-tunnel get secrets
```

If the install uses another name, put it in place of `mcp-tunnel`.